`GetVault` reaches beyond the vault record on Claude Platform on AWS. This AWS IAM action, in the `aws-external-anthropic` namespace, also authorizes `GET /v1/vaults/{id}/credentials` and `GET /v1/vaults/{id}/credentials/{id}`, the two routes for reading credentials stored in a vault. Granting it does not reveal secrets, however. The secret fields of a credential are write-only, and no request authorized by `GetVault` ever returns them.